**Worked Example: Abbreviations and Citations for a Draft Protocol**

Suppose a protocol is being drafted with the clinical trial protocol skill from Anthropic's life-sciences repository. Subsection 10.14 of Step 4 directs Claude to list every abbreviation the protocol uses, alphabetically, in about 30 lines, as "Abbreviation | Full Term". If the draft used the clinical, laboratory and regulatory terms below, the expansions from the skill's examples would give these entries:

```
ALT | Alanine Aminotransferase
ANC | Absolute Neutrophil Count
AST | Aspartate Aminotransferase
CFR | Code of Federal Regulations
CrCl | Creatinine Clearance
GCP | Good Clinical Practice
ICF | Informed Consent Form
ICH | International Council for Harmonisation
IDE | Investigational Device Exemption
IFU | Instructions for Use
IND | Investigational New Drug
IRB | Institutional Review Board
LVEF | Left Ventricular Ejection Fraction
PMA | Premarket Approval
QTc | Corrected QT Interval
ULN | Upper Limit of Normal
WOCBP | Women of Childbearing Potential
```

This excerpt would only be a start. The skill's examples are not the finished product, and the complete list must be specific to the protocol in hand, adding any other abbreviation the text contains.

Section 11 (References) comes next. An earlier trial that informed the design would be cited with its ClinicalTrials.gov NCT identifier. A publication on the disease would be formatted in AMA or Vancouver style. The manufacturer's Investigator's Brochure, IFU or technical specifications would be listed as intervention documentation, and the skill allows such an entry to be marked TBD if needed.